Sharing a Claude.ai chat with everyone in the organization is governed by an organization setting. A change to that setting shows up in the Claude Compliance API's activity feed at `GET /v1/compliance/activities`, inside a `ClaudeOrganizationSettingsUpdated` activity. Among the setting-change entries in that activity's `updates` array, the one for organization-wide chat sharing is the `ClaudeAIChatOrgSharingEnabled` object, whose `type` is `claude_ai_chat_org_sharing_enabled`.